A warehouse supervisor at a toy retailer has been reviewing stock with the back-office assistant, and one board game has sat for a long time. Now the question turns from how many are left to whether the price should drop.

In Anthropic's anthropics/commerce-agents repository, the merchant agent's pricing-promotions skill handles a slow mover handed over from inventory-operations. The item arrives with its units, age and pace. The skill tells Claude to add the margin room from pricing context, the data that `get_pricing_context` returns, and then say which way the numbers point. A markdown is staged, meaning held for approval, only if the operator picks it. The handover alone does not trigger one. The supervisor gets the stock figures and the margin room together with a direction, and nothing is staged for the board game until he chooses the markdown.